Claude Code's `/auto-mode-setup` command, the guided setup that teaches auto mode about a user's environment, works in each of the following situations, according to Anthropic's Claude changelog:

- in sessions on Amazon Bedrock
- in sessions on Google Cloud
- in sessions on Microsoft Foundry
- behind the Claude apps gateway
- with telemetry turned off

It is started by typing the command in a session:

```
/auto-mode-setup
```